**claude.ai/move-claude-science**

The address claude.ai/move-claude-science is where users of the closed Claude Science desktop app add their saved work to Claude. That work isn't deleted when access to the standalone app ends, which happened on December 16, 2026 (January 8, 2027 for Enterprise). Claude Science is now in Claude, and Anthropic also provides a migration FAQ about the move.